**Anthropic approved our company earlier. Now a coding assistant vendor has sent us a Verification Portal link. I assume each new vendor means filling out the whole application again?**

No, a company that Anthropic has already approved skips the application. Open the vendor's link to the Verification Portal, Anthropic's site for applying to programs such as Enterprise Frontier Safeguards (in beta), and link your company's Claude organization. You do that by signing in to the organization and clicking **Link profile**, which connects it to your user profile at the vendor. From there, go on to the Finish setup step. The link lasts about an hour, so request a fresh one from the vendor when you're ready to use it.